# Ticket Triage: Answering Claude Platform Workspace Access Requests

An internal help desk receives four requests about Claude Platform workspaces, which divide one organization's API usage among projects or teams. Each reply rests on how organization roles and workspace roles interact.

**Ticket 1: "I'm an organization developer, but I can't get into the new analytics workspace."**
Organization developers and organization users do not inherit access to additional workspaces. Someone must add them to each one explicitly. Automatic access goes only to organization admins, who become Workspace Admin everywhere, and organization billing members, who become Workspace Billing everywhere.

**Ticket 2: "Please make me Workspace Billing for analytics."**
Decline the request as written. This role, which views workspace billing information, cannot be assigned by hand. The only path to it is holding the organization billing role.

**Ticket 3: "I have the playground in analytics but can't create a key, although I can in staging."**
Roles are held per workspace, so both observations can be true. A Workspace User is limited to the playground, while a Workspace Developer creates and manages API keys and uses the API. Check which role the member has in each workspace.

**Ticket 4: "I'm Workspace Admin, yet I can't add a service account."**
Workspace Admin covers the workspace's settings and members. Adding a service account also takes an organization role: you must be an organization admin, or an organization developer who is Workspace Admin in that workspace. A qualified person opens the Service accounts page in the Claude Console (`platform.claude.com/keys/service-accounts`) and selects **Add to workspace** in the account's menu or on its own page. Filtering the list by workspace confirms the result.